A long answer from a current Claude model normally fits into one Claude API request, so stitching several requests together is seldom needed. The reason is output capacity, which reaches up to 128K tokens among Claude Opus 5.5, Claude Sonnet 5.5, Claude Fable 5.1 and Claude Haiku 5.5. The setting that controls how much of that capacity a request may use is `max_tokens`. Raising it replaces prefill continuation in most cases, since that technique (ending a request with an assistant message) works only on the legacy Claude Haiku 4.5.